Missing traces or mocks that no longer intercept calls are a known effect of upgrading the Anthropic Python SDK from `0.x` to v1, and the tools give no warning. OpenTelemetry and Sentry `httpx` instrumentation, along with the mocking libraries `vcrpy`, `respx` and `pytest-httpx`, attach to `httpx` itself, while the SDK now sends its requests through `httpx2`. The fix is one call placed ahead of every `httpx` import: `httpx2.alias_httpx()`.

```python
import httpx2
httpx2.alias_httpx()

from anthropic import Anthropic
```